**Finding the right page and the right person**

Tomás, an IT coordinator at a publishing house, has been asked to hook Claude in Slack up to the company's internal catalog service using signed tokens. He isn't sure where that is done or whether his account is allowed to do it.

The place is the **Federated agent access** page, listed under **Claude Tag** in the admin settings sidebar:

```
https://claude.ai/admin-settings/claude-tag/federated-cloud-access
```

Federated agent access lets Claude Tag's agent identity authenticate to your systems with short-lived tokens, and its connections are managed there. Connecting a gateway, cloud role, or authorization server takes an organization Owner, or an admin with full Claude Tag management permission. If Tomás holds neither, he needs a colleague who does. The page is missing for organizations whose compliance configuration excludes federated agent access.